The `data` array in a List Effective Spend Limits response holds `BetaSpendSummary` rows. This beta Claude API endpoint, `GET /v1/organizations/spend_limits/effective`, serves Claude Enterprise organizations only. Every row has nine fields: `actor`, `amount`, `auto_raise`, `currency`, `period`, `period_to_date_spend`, `scope`, `source` and `spend_limit_id`. Two of them can be `null`: `amount` when no limit applies for that row's period, and `auto_raise` unless the limit is the member's own per-user limit and has an automatic raise.